**Muting yourself versus muting everyone**

Silencing every participant so that none can unmute on their own is a host-only action, according to the Zoom plugin's Windows Meeting SDK guide, which passes userId 0 to mean all and `false` as the second argument. Silencing just the local user takes 0 or that user's own ID with `true`, and passing 0 to the unmute method reverses it. The calls are `MuteAudio` and `UnMuteAudio` on the audio controller, `audioCtrl`.

```cpp
// Mute all participants (host only, userId = 0 for all)
audioCtrl->MuteAudio(0, false);

// Mute yourself (userId = 0 or your own user ID)
audioCtrl->MuteAudio(0, true);

// Unmute yourself
audioCtrl->UnMuteAudio(0);
```